A research lab's software engineer, Dmitri, lists the agent notes in a store with `depth` set to `1`. His parser assumes that every row is a note, and it fails on some rows that have a different shape.

In the beta Memories API for Claude Managed Agents, each item in a List Memories response is a `BetaManagedAgentsMemoryListItem`, which is one of two types:

```
BetaManagedAgentsMemoryListItem = BetaManagedAgentsMemory or BetaManagedAgentsMemoryPrefix
```

The first is a `memory`, an actual entry in the store. The second is a `memory_prefix` marker, which appears when `depth` is `1`. The rows that broke Dmitri's parser were those markers. He changes the code so that, for results of `GET /v1/memory_stores/{memory_store_id}/memories` with `depth` at `1`, it treats `memory` items and `memory_prefix` markers as separate cases.